At a small company that makes lab instruments, a marketer is planning a launch, a support lead faces a ticket backlog, a product manager owes a spec, and a biologist needs to plan an experiment. They ask whether Claude can be set up for such different jobs. Four of the 11 plugins Anthropic open-sourced for Cowork match them; each plugin bundles components such as skills and slash commands to make Claude a specialist. Marketing drafts content, plans campaigns, and manages launches. Customer support triages issues, drafts responses, and surfaces solutions. Product management writes specs, prioritizes roadmaps, and tracks progress. Biology research searches literature, analyzes results, and plans experiments. Each person installs the plugin named for their own function.